A customer of a car-rental chat assistant reports a failed conversation at 2:14 p.m. The developer has only that timestamp and wants something precise to hand over, both when searching AWS logs and when writing to Anthropic.

Claude Platform on AWS, the Anthropic-operated Claude API accessed through AWS, puts two identifiers in the headers of every response:

| Header | Role | Use it for |
| --- | --- | --- |
| `x-amzn-requestid` | Primary, the AWS request ID | AWS tooling and AWS support |
| `request-id` | Secondary, the Anthropic request ID | Anthropic support |

The AWS request ID is the one indexed in AWS CloudTrail, so it is the value to use when investigating a call on the AWS side. A ticket to Anthropic support should quote `request-id`. If the assistant stores both headers beside each conversation turn, the next complaint maps to an exact request.